# Pairing session: why page content still appears in a trimmed web fetch response

*Two developers look at output from an agent built on the Claude Messages API with `claude-opus-5-6` and this web fetch tool definition:*

```json
{"type": "web_fetch_20260318", "name": "web_fetch", "response_inclusion": "excluded"}
```

**Ines:** I set `excluded`, yet this response contains an entire article. Is the version wrong?

**Tom:** The version is fine. `response_inclusion` needs `web_fetch_20260318` or later, and you have that. Without the setting you would get the default, `"full"`.

**Ines:** Then why is the article here?

**Tom:** The parameter has a narrow scope. It governs fetch result blocks only when a code execution call consumed the result and completed within that same response. That is the dynamic filtering path, where Claude runs code over a page before anything enters the context. Was this fetch made from code?

**Ines:** No, it was a direct call.

**Tom:** Direct results always come back in full. The same goes for results from a code execution call that paused before completing.

**Ines:** What is the reason for that?

**Tom:** You have to be able to send those blocks back in the next request, so the API never drops them.

**Ines:** One more thing. My dashboard counts fetches by counting result blocks, and some of those can now be dropped.

**Tom:** The response reports the number of fetches in `usage.server_tool_use.web_fetch_requests`. It's in the `usage` object with `input_tokens` and `output_tokens`.

**Ines:** Will this work on our Microsoft Foundry deployment hosted on Azure?

**Tom:** No. Those deployments support only `web_fetch_20250910`, which has no response inclusion.